**New to this: we hold our own S3 bucket for Enterprise Frontier Safeguards on Claude Platform. How long do transcripts and review files stay in it?**

Two variables in the Enterprise Frontier Safeguards (EFS) Terraform setup file control that. Objects under `transcripts/` and `review-summaries/` expire after `transcripts_expiry_days` (default 28), and their noncurrent versions expire 3 days later.

A further rule covers every object whose key starts with `review-`, which takes in cases, responses, summaries and notices. It uses `review_expiry_days` (default 2555) for current and noncurrent versions alike:

```hcl
rule {
  id     = "anthropic-efs-review-expiry"
  status = "Enabled"
  filter {
    prefix = "review-"
  }
  expiration {
    days = var.review_expiry_days
  }
  noncurrent_version_expiration {
    noncurrent_days = var.review_expiry_days
  }
}
```

Review summaries match both rules, so a summary expires after whichever period is shorter.